**We authenticate to Claude Platform on AWS with an API key instead of SigV4 signing, so the STS permissions don't matter for us, right?**

They do matter. The requirement applies to every principal that calls the API, whichever of the two methods it uses. The Claude Platform on AWS gateway calls AWS STS (Security Token Service) as your principal to get a JWT, which it forwards to Anthropic. That step needs both `sts:GetWebIdentityToken` and `sts:TagGetWebIdentityToken`.

You already have the pair if the principal carries `AnthropicReadOnlyAccess`, `AnthropicLimitedAccess`, or `AnthropicFullAccess`, or has administrator access. A custom policy has to grant the two actions itself, and for API key authentication it also needs `aws-external-anthropic:CallWithBearerToken` allowed on `"Resource": "*"`. A missing STS action produces a 403 `permission_error` that names it.